Beta release notes for a Model Context Protocol (MCP) SDK identify four things: the target specification release, the available functionality, known gaps, and where to report feedback. A second document, the public readiness summary, is kept up to date by SDK maintainers working with the MCP release managers. It lists SDK versions, conformance results, gaps, owners, and expected resolution dates.